**Making an MCP server's tools available to Claude in TypeScript**

Claude receives tools through the Anthropic Messages API as definitions with a `name`, a `description` and an `input_schema`. A Model Context Protocol (MCP) server's tools arrive in a slightly different shape, so the client in MCP's TypeScript "Build an MCP client" tutorial (SDK 2.0.0 or higher) rebuilds each one from the result of `listTools()`:

```typescript
toolsResult.tools.map((tool) => ({
  name: tool.name,
  description: tool.description,
  input_schema: tool.inputSchema,
}));
```

Only one key is renamed: the Messages API's snake_case `input_schema` gets its value from MCP's camelCase `inputSchema`.